# Team Chat API and Chatbot API: Two Authentication Models Compared

The partner-built Zoom plugin in Anthropic's knowledge-work-plugins GitHub repository is a Claude plugin for planning, building and debugging Zoom integrations. Its team-chat skill explains that Zoom Team Chat integrations commonly use one of two auth models. The two differ in whose identity a message or action carries: a user's or a bot's.

| | Team Chat API | Chatbot API |
|---|---|---|
| Level | User-level | Bot-level |
| Auth model | User OAuth (authorization code) | Client credentials |
| Messages and actions appear as | A user | A bot |
| Typical send endpoint | `POST /v2/chat/users/me/messages` | `POST /v2/im/chat/messages` |
| Typical scopes | `chat_message:write`, `chat_channel:read` | `imchat:bot` |

**The user-level model.** An integration whose messages or actions should appear as a user calls the Team Chat API and authenticates with User OAuth through the authorization code flow. Sending a message as the user typically goes to `POST /v2/chat/users/me/messages`. A scope is a named permission, and the skill lists two as typical for this API: `chat_message:write`, and `chat_channel:read` for listing channels.

**The bot-level model.** When messages or actions should appear as a bot, the integration calls the Chatbot API with client credentials. Its typical endpoint for sending a bot message is `POST /v2/im/chat/messages`. The skill puts the word "scope" in quotation marks when it names `imchat:bot`, and notes that this value is added by enabling the Chatbot feature on the Zoom app.

The skill labels these endpoints and scopes "typical", and it describes the two models as the ones that integrations commonly use.